**Q: I missed the last MCP Financial Services Interest Group meeting. I figured everything lives in Discord, but I can't find notes there. Where should I look?**

Check GitHub Discussions, in the Meeting Notes category. For each meeting of the Financial Services Interest Group (FSIG) of the Model Context Protocol (MCP) community, the agenda or a link to it is posted in that category before the meeting. Notes are then published to that same discussion within 48 hours. MCP meeting governance requires this. Discord plays a different part: the `#financial-services-ig` channel holds the thread where Facilitators collect agenda suggestions beforehand. If the meeting ended only a day ago, the 48-hour window hasn't closed and the notes may still be on their way.